**Q: If the verifier agent in Harness Loop finds a mismatch, will it edit the code to fix it?**

No, because the verifier is read-only. It is the owner of stage 5, verify, which is the last stage in the Harness Loop plugin by Thinh Le, and it is used after review as well as per slice as slices land.

The verifier cross-reads every seam from the producer side and the consumer side in the same pass, and it runs the project's recorded checks. Implementation is the role of a different agent, the builder, which owns stage 3. The stage 5 skill, harness-verify, is described as ending in a single verdict.